**Sorting Compliance API local sessions by product**

Code that groups local session transcripts by the product they came from needed two different checks for the products added on August 26, 2026, in beta for Claude Enterprise organizations. Claude for Microsoft 365 called for a prefix match on `office_agents`, while Claude Science called for the single value `claude_science`. Both checks were made against `product_surface` in the Compliance API local session endpoints.